**Q: My Claude Code skill stops asking for approval on the first run, then the prompts come back when I reply. Is that a bug?**

That is the intended behavior. A skill's `allowed-tools` frontmatter field lets Claude use the listed tools without prompting you, and it takes effect when either you or Claude invoke the skill. The grant is temporary, though. In the main conversation it clears as soon as you send a message after the turn that invoked the skill has ended, even though the skill's instructions stay in the conversation.

If you want certain tools pre-approved for the whole session, `allowed-tools` is the wrong place. Add allow rules to your Claude Code permission settings instead.